# The five keys of a message style in Claude Code mods

A Claude Code mod, which is a plugin with code, restyles messages in the Claude Desktop app's Code tab by passing a `style` object to `$.theme.set` (Claude Code v2.1.329 or later). Each key of that object names one part of the conversation.

`UserMessage` covers the messages you send, and `AssistantMessage` covers each block of text in Claude's replies. `Text` governs the words in both, but only for properties that `UserMessage` or `AssistantMessage` leaves unset. `Heading` targets headings inside Claude's replies, which take the reply's font when the key is absent. `ToolUse` styles the row of a tool call.

## What each key accepts

Properties fall into text properties (such as `color` and `fontSize`), box properties (such as `backgroundColor` and `radius`), and `rotate`, which tilts a message.

| Key | Text properties | Box properties | `rotate` |
| :- | :- | :- | :- |
| `Text` | Yes | No | No |
| `Heading` | Yes | No | No |
| `UserMessage` | Yes | Yes | Yes |
| `AssistantMessage` | Yes | Yes | Yes |
| `ToolUse` | `color` and `fontFamily` only | Yes | No |

A tool call's row can therefore have a border and a different font family, while `fontSize` is not among its options.

## What stays unchanged

Parts of the Code tab outside these keys keep the app's look. Examples are permission prompts, the questions Claude asks in a dialog, code blocks, and the prompt box.

## How values are written

Sizes are plain numbers measured in points, as in `lineHeight: 22`. The `ThemeStyle` entry in the types for your build gives the format and range of every value.